**How do I change one setting on an external key without resending the whole config?**

*I have an external key set up in my Anthropic organization and only want to tweak one field. Do I have to send the full object back?*

No. The Claude API has an Update External Key endpoint for this: `POST /v1/organizations/external_keys/{external_key_id}`. It performs a partial update of the external key config, which is your organization's CMEK key configuration. Put only the fields you want to change in the JSON body, and everything you omit keeps its current value.

Some fields may be locked, though. `display_name` can always be edited, while `geo` and `provider_config` are frozen once a workspace references the config. For a Google Cloud key, the provider and `key_name` can never be changed.